Descriptive naming is a best practice for tool functions, the Python functions that Claude can call in applications built with the Claude API. The guideline covers two kinds of names: the name of the function and the names of its parameters. Each should clearly indicate its purpose. In the signature below, the function name says what is returned and the parameter name says what it controls.

```python
def get_current_datetime(date_format="%Y-%m-%d %H:%M:%S"):
```